For scaffolding students' AI Fluency with the 4D Framework, an educator turns to the 3 lessons of "Introduction and approaches to teaching AI Fluency." To design assessments and assignments that develop and measure AI Fluency alongside disciplinary expertise, the 2 lessons of "Assessing AI Fluency" apply. Building an institution's capacity to integrate AI responsibly and meaningfully in pedagogy, assessment, and curricula across disciplines is the subject of the 2 lessons in "AI's Impact on disciplinary content." Together, these three parts make up Claude Academy's Teaching AI Fluency course.